Two sisters who run a bakery together have heard that an AI tool can take on their weekly reports and customer follow-ups, and they want to know which subscription they need and what to do first. Claude for Small Business, Anthropic's set of connectors and ready-to-run workflows, is available on every paid Claude plan. Because there are two of them, Anthropic's recommendation applies: it suggests the Team plan for businesses with more than one person. Getting started takes three moves. They install Claude for Small Business, say "set me up," and connect a tool or two that the bakery already uses. If they want written help along the way, Claude Academy has a step-by-step install guide and the list of workflows.